**Keeping vendor keys out of YAML, agent files and flags**

Because `ant apply` sends YAML and agent files whole, a vendor key placed in one of them would be sent along with it. Such files must never contain a key, and a CLI flag must never carry one either. The road trip planner, a Claude Managed Agents quickstart in anthropics/claude-quickstarts, instead delivers secrets to its vault in exactly one way: through the heredocs inside `agents/setup.sh`.